**Q: Claude Desktop updated itself in the middle of my scheduled task, and when the app came back, the work carried on without me. Is that intended? How do I prevent it?**

It's intended in Claude Desktop on third-party (3P) 19.39161.0 or later. A scheduled run that a quit or an update interrupted in the last 24 hours can continue when the app next starts, even with nobody at the device. Tasks that you start yourself in the Claude tab and local Code sessions can continue in the same way.

Quitting the app doesn't guarantee that the work is over. To keep a run, task, or session from continuing, click **Stop** in it before you quit.